**Q: Our contact has no Spark data and no activity at all, just a senior-sounding title. I take it the Common Room skill won't label them an Economic Buyer from that?**

That's right. Spark, read through `sparkSummary`, is what normally assigns a contact a persona such as Economic Buyer or Champion. With neither Spark nor activity, the Common Room contact-research skill sets the persona to Unknown and says never to guess one from title alone. There is a middle case: if `sparkSummary` is null but real activity exists, such as recent actions or website visits, Claude is told to infer a persona from that activity and to say that it is inferred.